Dana runs her company's LLM gateway, the proxy that forwards model requests to its provider. She configured it to read tokens only from bearer authorization headers, and pilot users of the Claude add-in for Word are now being turned away even though their tokens are valid.

The likely cause is the header. On the LLM gateway path, the Claude add-in for Microsoft 365 sends the gateway token in the `x-api-key` header with every request by default. An admin can change this in the manifest, the file used to deploy the add-in, by setting:

```
gateway_auth_header: authorization
```

With that setting, the add-in sends the token this way instead:

```
Authorization: Bearer <token>
```

A gateway that already accepts `x-api-key` works with the default, and the manifest needs no such setting.